**Four misconceptions about the `auto` policy**

Each belief below is a wrong reading of `auto`, the permission policy in Claude Managed Agents (beta) that lets the server allow, deny, or ask about each tool call.

*"It is already on."* In the API, no toolset uses `auto` by default. You enable it by setting `permission_policy` to `{"type": "auto"}`. For the agent toolset or an MCP toolset, the setting goes in `default_config` to cover every tool, or in a `configs` entry to cover one. A custom tool takes it in its own definition. Amazon Bedrock differs: an agent or MCP toolset sent without a policy gets `auto`, or `always_ask` where `auto` isn't available.

*"Somebody looks at each call."* No person reviews a call that the server allows, and what that call does might not be reversible. `auto` is not a human checkpoint. A tool whose calls need a person's review before they run must use `always_ask`.

*"My client can approve a blocked call anyway."* A denial for high risk is final for your client, which has no way to override it. The session continues, and the agent receives an error tool result with `is_error` set to `true` and the content `Permission to use {tool_name} has been denied.`

*"A denial proves the call was dangerous."* The tool-use event's `evaluation` object holds a `reason_code` that says why. The value `"high_risk"` means the server evaluated the call as high-risk. The value `"indeterminate"` on a `deny` means the server denied the call without a determination, such as when the organization is out of credits or at a spend limit. That same `"indeterminate"` value on an `ask` describes a different case: the server reached no determination, so the call paused for your approval.